**Arguments and limits for `example_search_users`?**

`example_search_users`, the search tool in the MCP TypeScript SDK v2 example of Anthropic's mcp-builder skill, declares four arguments in a `z.strictObject`, each with a `.describe()` text. `query` is a string of 2 to 200 characters. `limit` is an integer from 1 to 100 with a default of 20, and `offset` is an integer of at least 0 with a default of 0. `response_format` accepts "markdown" or "json" from the TypeScript enum `ResponseFormat` and defaults to markdown.

```typescript
inputSchema: z.strictObject({
  query: z.string().min(2).max(200).describe("Text to match against user names and emails"),
  limit: z.number().int().min(1).max(100).default(20).describe("Maximum number of users to return"),
  offset: z.number().int().min(0).default(0).describe("Number of matches to skip, for pagination"),
  response_format: z.enum(ResponseFormat).default(ResponseFormat.MARKDOWN)
    .describe("'markdown' for readable text, 'json' for structured data")
})
```